The Claude Motion to Mirage plugin, listed in the Claude marketplace, comes with a single tool. That tool is named `import-claude-motion-from-url`, and it is the only entry under the Tools heading of the plugin's listing. The plugin as a whole exists to import a Claude Motion video into Mirage so that the video can be edited further there.